**Q: No scheduled exports yet. Can I drag a CSV into the chat to get started with Claude for Manufacturing?**

Yes. The plugin's `onboarding` skill treats a file dragged into the conversation as a valid first-run source. Claude is to confirm it the same way as any export, one file at a time, and record its cadence as "manual, not scheduled". The limit concerns the plugin's morning pulse, and the skill has Claude explain it in one line: *"That works today. The morning pulse runs on its own overnight, so it needs this file landing on a schedule or a live connector — here's the export spec for IT."*